A Claude Enterprise admin who wants SCIM members or groups refreshed on demand, without waiting for automatic syncing from the identity provider, can start from either of two admin pages and will be asked to pick members, groups, or both. One route is Organization settings > Groups, where the control under SCIM sync is labeled "Check for updates". The other is Organization settings > Organization and access, where scrolling to User provisioning reveals the "Sync" button.